A thinking block is the part of a response that carries a model's reasoning, and those written by Claude Fable 5.2 can't be read by most other models. The consequence appears when a conversation moves from Claude Fable 5.2 to a different model: the reasoning accumulated so far may not come along. Going back to Claude Fable 5.1 is one such case, where the blocks are dropped and no error is raised. Some switches do keep the reasoning, so each one needs checking.